**Q: I tried lining up my Square sales report with my bank deposits, and every single row is off by a little. What am I doing wrong, and how does Anthropic's month-end-prep skill avoid it?**

You are probably comparing gross to net. As the month-end-prep skill in the small-business plugin explains, the ledger records the net bank deposit, while the processor's report shows the gross sale. Matching those two directly makes every row show a discrepancy exactly the size of the fee. The skill's rule is to compare net to net: use the processor's net payout, which is gross minus fees, as the figure to match against the ledger's bank deposit line.